**How a single-shot `query()` fails, and what that means for checkpoints**

A single-shot `query()` in the TypeScript Claude Agent SDK throws after it yields an error result. For that reason, the loop that captures file checkpoint UUIDs and the session ID belongs inside `try`/`catch`. When the failure was an error result, the loop has already captured both, so a later rewind remains possible. Connection or process failures are the exception, because they yield no result message.

```typescript
try {
  for await (const message of response) {
    if (message.type === "user" && message.uuid && !checkpointId) {
      checkpointId = message.uuid;
    }
    if ("session_id" in message && !sessionId) {
      sessionId = message.session_id;
    }
  }
} catch (error) {
  console.error(`Session ended with an error: ${error}`);
}
```